**Two customers ended their Claude links on the same morning. One token died right away, the other kept going. Why the difference?**

Check which scope each connection was approved under. In Claude Platform OAuth (beta, so behavior can change and it might not suit production), the rule after a connection ends is that its tokens stop working, and the Claude API refuses requests that bill that customer with `user_profile_billing_not_authorized`.

The exception concerns the deprecated `org:billing_attribution` scope. An access token from a connection approved with it might keep working until it expires, which would explain the survivor. Access tokens last up to 1 hour. Since such a token only *might* stay usable, a token that still works isn't proof that the connection is alive.